Every other terminal is closed, and Yuki, a robotics student, has confirmed that no other Claude Code process is running on her machine. Her one remaining session still says:

```text
Could not refresh your login because another Claude Code process is refreshing it (or exited mid-refresh) · Try again in a minute; if it keeps happening, close other Claude Code windows or sign in again with /login
```

Claude Code processes on one machine share a refresh lock for renewing a saved claude.ai login. A process can exit and leave that lock behind, which is the case the words `exited mid-refresh` describe.

When the message returns with no other Claude Code process running, the fix is to run `/login` at the prompt. That works because signing in again doesn't wait on the refresh lock.